**Which commit did the plugin marketplace last read?**

When a synchronization attempt gets through to a plugin marketplace's Git repository, the commit it read is recorded, even if that content is then not accepted. An attempt with a `sync_status` of `failed_auth` or `failed_transient` leaves the earlier commit in place. Nothing is recorded (null) until the first read, or ever for a marketplace without repository synchronization. Claude Enterprise organizations find this commit in `last_sync_read_sha` from the Claude API's `GET /v1/organizations/plugin_marketplaces`, and should check `sync_status` for acceptance.